Finding the full token subject of a new Claude Tag agent takes one failed call: the sample gateway in anthropics/claude-tag-wif-gateway-sample rejects the unmapped agent's first request with 403 but still writes down the verified subject. Before copying that value into `config.yaml`, compare it with the Subject prefix in the **Connect a gateway** dialog of Claude Tag admin settings, and never add one with a different prefix, since other organizations' agents can appear as well. Remove any previously pinned subject that fails this comparison. The record to read is the gateway's authorization log.